**Where do cost and latency get declared for an eval hill-climb? And rates for a custom model?**

Both belong in `_state.json`, the file holding loop state and report settings when you iteratively improve a Claude-powered app against a fixed eval. Performance fields go under `perf_fields`, each with an `id`, a `label` and a `unit`. Rates go under `prices`, which maps a model name to an input rate (`in`) and an output rate (`out`).

```json
"perf_fields": [
  {"id": "cost_usd",  "label": "Cost",    "unit": "$"},
  {"id": "latency_s", "label": "Latency", "unit": "s"}
],
"prices": { "my-custom-model": {"in": 2.0, "out": 8.0} }
```

Both keys are optional. Setting `perf_fields` overrides what the report would otherwise infer from your data.